Enterprise Frontier Safeguards (EFS) on Claude Platform on AWS, in beta, gives Sealed Safety Data a retention period of up to 28 days after the customer sends the request. The number isn't special to AWS: Claude Platform and Claude Models on Google Cloud (Anthropic managed) share that limit. Sealed Safety Data is made up of prompts, responses, and model reasoning, encrypted in Anthropic's format, and it goes to storage that the customer provides.